Finance has asked Owen how many machines his data-analysis agent will need, and his guess of "a few dozen users per server" has nothing behind it. The agent runs on the Claude Agent SDK, where every session gets its own subprocess. The number of concurrent sessions on a host is therefore limited by how many subprocesses fit in its RAM:

```text
agents per host = (host RAM - overhead) / (per-session RAM ceiling)
```

The per-session ceiling comes from measurement. Owen runs a representative session to the length he expects in production, under the tool load he expects, and records the peak RSS (resident memory). An idle reading would be too low, because memory grows with session length and tool activity.

Suppose a host has 32 GiB, he sets aside 2 GiB as overhead, and his test peaks at 2 GiB. That works out to (32 − 2) / 2 = 15 agents per host.